# A Tour of the Screen: What Claude Code 2.1.332 Added to the Interface

Claude Code 2.1.332 placed new information in several parts of its interface. This tour visits them in turn.

**The startup header.** A user's Cyber Verification Program access tier appears beside the model name. Two conditions must hold: the tier applies to that model, and the user is signed in with a claude.ai account.

**The `/` menu.** Entries written as `server:skill` are skills supplied by MCP servers, which this release introduced in beta. The prefix belongs to those skills alone, and other skills are listed under their usual names.

**The footer.** A flagged message can put a session on a different model. While that lasts, a footer line stays visible, and it remains until the user picks a model with `/model`.

**The held-message prompt.** Messages from other sessions can be held, with a prompt shown for them. That prompt gained an option labelled "Always deliver".

**VS Code and Desktop's Code tab.** Both received a pair of messages about session state:

- A warning appears when part of a session couldn't be saved. It says how to save it with `/compact`.
- A notice appears when a resumed session's earlier messages weren't loaded. The terminal already displayed this one, so the release extended it to these two places.

Two of these additions point to a command as the next step: `/model` ends the footer line, and `/compact` is what the save warning directs the user to.